**How is Cyera Agent Guardian supposed to keep autonomous systems within their limits? I've evaluated a few governance tools and want to know what this one relies on.**

It relies on the data and on how that data is classified. Cyera's Claude Marketplace listing covers this under "Govern with High-Precision Data Context," where it speaks of anchoring Agent Guardian in the data itself. The mechanism it names is classification, which Cyera calls "industry-leading"; that label is the company's own. The stated purpose is that autonomous systems operate strictly within their authorized business boundaries.